**Auto mode with no fallback prompts in Claude Code**

*What config gets me auto mode in Claude Code where anything that still wants approval is refused instead of hanging?*

Combine two keys in `~/.claude/settings.json`:

```json
{
  "permissions": {
    "defaultMode": "auto",
    "denyInsteadOfPrompting": true
  }
}
```

`defaultMode` set to `"auto"` starts sessions in auto mode, where a background classifier checks actions such as shell commands and network requests against your request. `denyInsteadOfPrompting`, which needs Claude Code v2.1.319 or later, denies whatever would still fall back to a permission prompt so the turn can continue. Use your user settings file for this: `auto` doesn't take effect from project or local settings, and a repository can't set `denyInsteadOfPrompting` for you.